A marketing director deciding whether to give her staff time to learn an AI coding tool wants a plain statement of what the gain is supposed to be. Anthropic's January 26, 2026 article on its Growth Marketing team, part of the "How Anthropic uses Claude" series, made that argument. It said an opportunity is developing for teams that adopt tools like Claude Code to spend less time on repetitive execution and more time on the things that matter to their job. The article's main evidence was growth marketer Austin Lau, whose ad creation went from 30 minutes to 30 seconds per ad, along with time savings that Anthropic reported for five other marketing teams.